**Seeing what each Claude setting costs in tokens and time**

A team building a code-review tool on Claude Platform wants real numbers on token use and response time before it settles on a configuration. It can take one representative review prompt, submit that identical text at each of Claude's effort levels, and record how many tokens every run consumed and how long it lasted. The resulting figures show how the levels differ for that prompt. This test is the subject of "Comparing effort levels," which Anthropic lists among its thinking examples.